**Q: When Claude builds a team report with the Common Room manager-report skill, does it pull every rep action and count them up itself?**

No. The manager-report skill, part of the partner-built Common Room plugin in Anthropic's knowledge-work-plugins repository, gets its answers from the `commonroom_query_analytics` tool. That tool does the totalling on the server, so a single call returns a small table of results. The skill's instruction to Claude on this point is explicit: "Never page through action rows to count things yourself." A question such as "how many contacts did each rep research last week?" is therefore answered by an analytics query whose totals arrive already computed.